# Worked example: one Cowork research task, link by link

Dana runs a Cowork task on her computer in **Manual** mode, using the latest version of Claude Desktop on an account that has the web fetch prompt. Her organization doesn't use its own model provider. Earlier versions and cloud tasks can behave differently.

**First message.** Dana pastes three article addresses into the message box and sends. Claude fetches all three without asking, because typed or pasted links in the box at send time are allowed, up to 100 in each message.

**Following links.** The first article links to another page on the same site, which Claude fetches freely. Its link to a different site doesn't qualify. The second article's address redirected to another site, so none of the links on that page qualify either.

**A quote.** Dana adds a quote to her next message, and one link appears only inside the quote. Claude asks. She selects **Allow once**, which fetches that single link. A link found only in a comment, in page data added to the message, or in a connected document whose text is part of the message would also trigger a prompt.

**A failed send.** Her third message doesn't go through, so she uses **Retry**. Its link appears nowhere else in the task, and Claude asks. This prompt offers **Allow all for this website**, a button that only some prompts have.

**Prefilled text.** An app puts text into the message box, and Dana edits it before sending. Claude still asks about the link in it, as it would if a web address had placed the text there. She selects **Deny**, and Claude continues without the page.